Once a customer of yours matches Anthropic's zero data retention (ZDR) eligibility list, record the match on their Claude API user profile, citing the exact list version you checked. Citing a retired version, or an ID that was never published, gets a `400`. Send `POST /v1/user_profiles/{id}` with the `platform-efs-attestation-2026-11-05` beta and set only this key within `policy_attestations`, leaving the others as they are:

```json
"efs_edc_20261119": {"type": "list", "eligibility_list_id": "elst_..."}
```